**`addTools()` with a runnable tool (Anthropic TypeScript SDK)**

When `BetaToolRunner.addTools()` receives a runnable tool, meaning a tool with a `run` function that the runner executes, the model can call it starting from the request that carries its definition. If the runner already holds a runnable tool with that name, the new one takes its place straight away. As a result, a call the model has already made in the message you are handling executes the new tool. The method requires the `inline-tools-2026-09-15` beta.

```ts
runner.addTools(queryDatabaseTool);
```